Anthropic.Mcp 1.0.0, published on 2026-10-21 in the Anthropic C# SDK, contained two breaking changes. The first was support for the new API version 2026-10-21. The second was a new minimum dependency: the package started requiring `Anthropic` 13.0.0 or later. Only the API version change was also listed as a feature of the release; the dependency requirement appeared solely under breaking changes.